**Legacy service on extended thinking here. It forces a tool so the output matches a schema, and the Claude API rejects the request. What's the replacement?**

The rejection is by design: extended thinking, which is deprecated, returns a 400 error when `tool_choice` is `any` or `tool`. It accepts `auto` and `none`, and so does adaptive thinking. For a guaranteed shape, use strict tool use or structured outputs, the features meant to fix the form of a tool's input or of the answer. Moving to adaptive thinking and continuing to force the call avoids the 400 only on models that support forced tool use, and the response then opens with the call and has no thinking block. Models without that support reject forced calls on every request.